**Watching a Message Batch from a browser or from code**

*Hi! Our product manager keeps asking me how the Claude batch jobs are going. Does someone have to run a script every time, or is there a web page for it?*

Both routes exist for the Message Batches API. In a browser, the Console shows the state of your batches at https://platform.claude.com/workspaces/default/messages/batches. From code, use the retrieval endpoint, `messages/batches/retrieve`, which takes the batch's ID. With the Python SDK:

```python
import anthropic

client = anthropic.Anthropic()

message_batch = client.messages.batches.retrieve("msgbatch_01HkcTjaV5uDC8jWR4ZsDV8d")
print(message_batch.processing_status)
```

The printed value is `in_progress` while requests are being processed, and it becomes `ended` when all of them have finished and results are ready.